**Q: Do I have to dismiss the "Waiting for API response" banner in Claude Code? And when should I actually worry about it?**

There is nothing to dismiss. The banner, which appears after Claude Code has gone at least 20 seconds without data for a request, clears on its own as soon as data starts flowing again or a retry succeeds. The pattern to watch for is repetition: if the banner reappears on every attempt, treat it as a network issue and troubleshoot your connection. One separate case applies if you connect through a gateway and the banner comes and goes while Claude thinks. There, update Claude Code to v2.1.309 or later, which waits 45 seconds before showing the banner on those connections.